**How a scheduled deployment reports failure**

A scheduled deployment in Claude Managed Agents (beta, header `managed-agents-2026-04-01`) runs an agent on a cron schedule and creates one session per firing. Every attempt to fire leaves a deployment run record. When the platform refuses to create the session, that record holds an `error` object, and its `type` names the reason. The types include `environment_archived_error`, `agent_archived_error`, `vault_not_found_error`, `vault_archived_error`, `session_rate_limited_error` and `unknown_error`.

These failures differ in what they do to the schedule.

A rate-limited trigger is written down at once as a `session_rate_limited_error` run. It is not retried, and the deployment makes its next attempt at the next scheduled occurrence. Rate limits on API calls made inside a session are a separate matter, which the session handles itself.

An unrecoverable error, such as an archived environment, an archived vault or a vault that cannot be found, stops the schedule. The trigger records a failed run and pauses the deployment, and `paused_reason.error.type` on the deployment carries the same value as the run's `error.type`. An operator repairs the resource or points the deployment at a different one, and then unpauses.

Async tools, enabled with `async_tools: {type: "enabled"}`, have their own rule. A run that cannot have them fails with `session_creation_rejected_error`, but the deployment stays unpaused. When this failure keeps recurring, the remedy is to update the deployment with `async_tools: {type: "disabled"}`.

The Python SDK lists only the failed runs of a deployment like this:

```python
for run in client.beta.deployment_runs.list(deployment_id=deployment.id, has_error=True):
    print(run.created_at, run.error.type, run.error.message)
```